During code review for a volunteer-rota app, two engineers disagree about this snippet. One believes that listing a single setting for one action wipes out the shared setting for it.

```json
{
  "type": "mcp_toolset",
  "mcp_server_name": "google-calendar-mcp",
  "default_config": { "defer_loading": true },
  "configs": {
    "search_events": { "enabled": false }
  }
}
```

The snippet is a toolset for the MCP connector, the beta Messages API feature that reaches remote Model Context Protocol (MCP) servers, and its values merge rather than replace one another. Tool-specific settings in `configs` rank highest, the set-level `default_config` comes next, and system defaults (`enabled: true`, `defer_loading: false`) fill whatever is left.

So `search_events` ends up with `enabled: false` from `configs` and still has `defer_loading: true` from `default_config`. Every other tool gets `enabled: true` from the system default and `defer_loading: true` from the set. Deferred loading means a description isn't sent to the model initially; it is used with the tool search tool.